**Q: What protections are built into the output of the tabular-review skill in Anthropic's claude-for-legal corporate-legal plugin? I've supervised enough diligence to want specifics.**

The `tabular-review` skill sets out safeguards at three levels. Every output gets the work-product header, which is taken from the plugin config and placed as a top row. Every cell gets either a source citation or a flagged state. A citation is a verbatim quote with its location in the document, and the states other than `answered` are `not_present`, `unclear` and `needs_review`. The summary delivered after the table explicitly says that verification is required. In the Excel output, a `Verified` column adds a further safeguard by making the verification state of the table auditable.